Examples 1 to 4 in the `EXAMPLES` string share a reply pattern. This string holds the sample conversations in Anthropic's Python insurance support chatbot for the Claude API. In each of the four, the assistant answers what was asked and then finishes on a follow-up question. The closing lines for commercial insurance, business hours, car insurance and electric car insurance are, in order:

```text
Would you like to know more about these offerings?
How else can I assist you today?
Would you like more details on any of these coverages, or do you have specific questions about insuring your vehicle?
Is there a specific electric vehicle you're looking to insure, or would you like more details on any of these coverages?
```